An integration developer, Farah, sometimes bypasses the typed methods of the Anthropic Python SDK and sends a prebuilt binary payload straight to an endpoint. On `0.x` this worked but printed a deprecation warning that she ignored. The upgrade to v1 means she has to deal with it.

She uses the low-level request methods `client.get/post/put/patch/delete`, which used to accept `bytes` for `body=`. In v1, `body=` is always JSON-serialised, and raw payloads go through `content=`:

```python
# Before (0.x)
client.post("/v1/example", body=b"raw payload", cast_to=httpx.Response)

# After (v1)
client.post("/v1/example", content=b"raw payload", cast_to=httpx2.Response)
```

The `cast_to` type changes as well, because v1 is built on `httpx2` instead of `httpx`. The `content=` argument also accepts iterators for streaming uploads. Farah leaves `body=` in place on the calls whose data is meant to be sent as JSON.